Farah runs internal tooling at an insurance firm, where bug reports sit in a ticket tracker, code review happens on a hosted platform, and reference data lives in company databases. She wants to know whether a coding agent can reach those systems or sees only the code in front of it.

According to the page for Anthropic's "Claude Code: Foundations" webinar, Claude Code connects to existing systems via MCP. MCP is the means of connection that the page names, and it gives three examples of what can be connected: Jira, GitHub and internal databases. Those correspond to Farah's tickets, her code hosting and her company data.

The one-hour webinar covers MCP in the part on scaling from one agent to a fleet, so that is the portion Farah would want to follow most closely.